**`totalTokens`, `maxTokens` and `rawMaxTokens`**

`totalTokens` in the Python Agent SDK's `ContextUsageResponse` (returned by `ClaudeSDKClient.get_context_usage()`) is the session's current context usage. `maxTokens` is the window that this usage is measured against. It equals the model's context window, unless a lower auto-compaction window applies, in which case it equals that lower window. `rawMaxTokens` carries the same value as `maxTokens`.

```python
# usage is the ContextUsageResponse from get_context_usage()
print(usage["totalTokens"], "of", usage["maxTokens"])
```